Removing the only routing rule that covers an existing Claude for Government member doesn't lock that member out. They remain in the organization they already belong to, and signing in continues to work for them. People with no account are treated differently: when nothing matches them, they are refused. That refusal for matching no rule is limited to such newcomers.